**"Caller: model (direct)"**

"Caller: model (direct)" is a label printed by the Python visualization helper in the Claude Cookbook's Programmatic Tool Calling (PTC) tutorial, published November 24, 2025. It means the model itself issued the tool call. In the baseline run, where claude-sonnet-4-6 used traditional tool calling on the Claude API, the helper attached this label to every tool call, including all eight `get_expenses` requests in one response. An entry looks like this:

```
Tool Use: get_expenses
├── ID: toolu_01Wu8LLTT2sKTTqpVwGT65Lj
├── Caller: model (direct)
```